`claims` is a matcher of type map<string, string> in the `match` block of a Workload Identity Federation rule on Claude Platform. Each key names a top-level JWT claim, and each value is the exact string that claim must hold. Nested, numeric, boolean or complex claims, such as lists and maps, call for a different tool: the `condition` matcher, which takes a Common Expression Language (CEL) expression.